A hand-built page is an HTML file written in addition to the `report.html` that the Claude API skill's hillclimb builder generates. Two situations justify one: a guide calls for it, or the user asks for something that `report.html` does not show. With the lite report, such requests include a chart, the diff on the page and a dashboard. The page covers what was asked for and links to `report.html` for the remainder. When the user already has a viewer they like, that viewer is used instead.